**What decides which tax jurisdiction our Claude Team plan falls under? I'd always assumed it was whichever VAT ID we typed in.**

The billing address is what determines it. On a Claude Team plan, your billing address sets your tax jurisdiction, so that is the detail to check when you want to know which jurisdiction applies. Address also matters at signup, where the optional Tax or VAT ID field appears only if the address you enter is eligible for tax purposes. If you change billing details later, the update applies only to future billing cycles, and invoices that are already completed can't be updated retroactively.